A Covered Model is a Claude model that comes with a 30-day data retention requirement. On Claude Models on Google Cloud (Google managed), which Google runs as part of Agent Platform, the requirement applies unless you qualify to use the model with zero data retention. Your account team can tell you whether you qualify. Claude Opus 5.6 is one such model, and you satisfy its requirement by turning on data sharing. That setting has a consequence: Anthropic gains access to the prompts you send to Claude Opus 5.6 and to the responses it returns.